**Three Zoom webhook variables compared**

The webhooks skill of the Zoom plugin, a partner-built Claude plugin in Anthropic's anthropics/knowledge-work-plugins GitHub repository, names three standard `.env` keys for Zoom webhooks. They differ in status and in what they verify.

| Variable | Status | Purpose |
| --- | --- | --- |
| `ZOOM_WEBHOOK_SECRET` | Required | HMAC signature verification for webhook payloads |
| `WEBHOOK_SECRET_TOKEN` | Alias | The same secret token under an alternate name |
| `ZOOM_VERIFICATION_TOKEN` | Legacy only | Legacy endpoint verification |

The first two rows describe one secret. `ZOOM_WEBHOOK_SECRET` is the only key that the plugin's reference marks as required, and it is used to check the HMAC (hash-based message authentication code) signature on a webhook payload. `WEBHOOK_SECRET_TOKEN` is an alias, meaning a second variable name for that same Secret Token, and its value is found in the same place as the value of `ZOOM_WEBHOOK_SECRET`.

The third row has a different purpose and a different origin. `ZOOM_VERIFICATION_TOKEN` serves legacy endpoint verification, and its value comes from a legacy field in Zoom Marketplace that appears in older app configurations. It is not listed as an alias of the other two.

For current implementations, the plugin's guidance is to prefer `ZOOM_WEBHOOK_SECRET`, the Secret Token. The verification token is labelled for legacy use only.